A solo developer wants to try an idea for a houseplant-care advisor over lunch. Before writing any code, she starts listing integrations, instructions and labels, assuming that the platform will refuse an incomplete definition.

Most of that list can wait. In Claude Managed Agents, an agent is a persisted, versioned object that must exist before a session can start, and `agents.create()` requires just two fields: `name` and `model`. With the TypeScript SDK:

```ts
const agent = await client.beta.agents.create({
  name: "Plant Advisor",
  model: "claude-opus-5-6",
});
```

The other seven configuration fields are optional: `system`, `tools`, `mcp_servers`, `skills`, `description`, `multiagent` and `metadata`. She would add `system` once she wants to define the advisor's behavior, and `tools` once it needs pre-built, MCP or custom client-side tools. To talk to the agent, she then creates a session, which needs the agent reference and an `environment_id`.